# Memo to the agents team: rules for changing a cached session

**Scope:** agents on the Claude API that use prompt caching and compaction, which summarizes a long conversation at a token trigger. The cost evidence comes from Anthropic's August 2026 triage tests on Claude Sonnet 5 with the 5-minute cache.

**Rule 1: no status line at the front of the system prompt.** In the August 18 runs, 25 tokens placed there meant that nothing was read from the cache, and the job cost more than it did with caching off. The average was $4.24 USD per run, and a later re-run with the same configuration gave $4.28 USD. Put the line at the end of the newest user turn, after the last cache breakpoint.

**Rule 2: hold cache-breaking edits until just after a compaction.** In the August 24 test, an effort switch and one added tool made mid-session cost $0.23 USD per session in cache re-writes, and $0.20 USD more than the same edits made right after compaction (95% confidence interval $0.11 to $0.29 USD). That comparison includes a cheap $0.82 USD session, in which the model mis-called the search tool after compaction and got empty results. Excluding it, the mid-session average is $0.98 USD.

**Rule 3: wait for the request after the compaction, not the one that triggers it.** Edits on the first request afterward held cache reads at 91% of prompt tokens, with re-write costs within $0.01 USD of making no change. On the triggering request, reads fell to 86%.

**Warning for other models:** in a November 9, 2026 test on Claude Opus 5.5 and Claude Fable 5.2 with `prefix_mismatch_behavior` set to `"error"`, adding a tool after a compaction, while sending back a reply with a thinking block, returned a 400 error.